Claude in Chrome is a browser extension that adds Claude as a sidebar in Google Chrome. It can observe what the user is working on and take actions directly within the browser. It is best for web research, email management and browser automation. Typical uses include summarizing articles, research papers or web pages, drafting email responses, filling out repetitive forms, and testing website features or navigating multi-step workflows without manually clicking through each step.